**Q: cosign needs a signer identity and an issuer. Which values go there for Anthropic's MCP tunnel releases, and are they permanent?**

When you verify the Claude Enterprise MCP tunnel Helm chart and the `tunnel-gateway` and `tunnel-client` images with cosign 3 or later, pass these two flags to both `cosign verify` and `cosign verify-attestation`:

```bash
--certificate-identity-regexp '^https://github\.com/anthropics/(mcp-gateway|tunnel)/\.github/workflows/publish\.yml@refs/heads/main$'
--certificate-oidc-issuer https://token.actions.githubusercontent.com
```

The regular expression matches the `publish.yml` workflow on the `main` branch of `anthropics/mcp-gateway` or `anthropics/tunnel`. Don't treat it as fixed forever. If the signing identity changes, the MCP tunnel releases page publishes the new value for `--certificate-identity-regexp`, and that page is also where you get the chart version and digests.